**A `\r\n` inside a tool argument**

Copying a malicious value that contains `\r\n` or other control characters straight into an HTTP header could let an attacker slip in additional headers or cut the header section short. This is header injection, and it matters to Model Context Protocol (MCP) clients that mirror request values into headers over Streamable HTTP. The countermeasure keeps control characters out of header values and applies Base64 to non-ASCII text. SEP-2243 (created 2026-02-04) calls these its Value Encoding rules and makes following them a MUST for clients.